Looking in two places is necessary for some Claude Enterprise MCP tunnel installs. Inside the install you read the server certificate's expiry and confirm that its renewal is running. On the tunnel's page in claude.ai you read when the certificate authority (CA) expires, so that you can replace it in time. When that CA was created by setup and not supplied by you, this routine belongs to the setup token certificate option.